**First break (Claude API, preserved thinking metric)**

A first break is the earliest turn at which a conversation's replayed `thinking` block fails the Claude API's prefix check, the test that the conversation before the block is unchanged. Reports on preserved thinking should give the number of conversations that have a first break, along with the turn where each one happened. This is the meaningful figure because a stale block fails again on every later request, so counting failure entries per request repeats the same break many times.